**Sending an honest server's code to the wrong place**

Suppose a Model Context Protocol (MCP) client deals with two authorization servers, one honest and one under an attacker's control. The honest server issues an authorization code or a token, and the attacker's aim is to have the client deliver it to the attacker's server. The 2026-07-28 MCP specification defines a required defense in its Authorization Response Validation rules. RFC 9207 Section 1 describes the threat itself, which is called a mix-up attack.